Before restricting its Claude organization to trusted networks, a team building a code-review agent with Claude Managed Agents drafts a checklist. It has two lines so far, "office" and "production", and the lead suspects that something is missing.

The way to avoid a lockout under IP allowlisting (in beta) is to list every network before turning it on. The inventory should cover data centers, CI systems, offices, VPNs, proxies, and the workers of any self-hosted sandboxes. Each one needs its public addresses, both IPv4 and IPv6.

Home and mobile connections deserve caution, because their addresses can often change without notice. An engineer whose home address is listed today may be blocked later. The settings page won't catch omissions either: on save it checks only the current address of the person saving.